**The `/schedule` command and its alias in Claude Code**

Claude Code's `/schedule` command can be reached under a second name, `/routines`, which is an alias for it. That alias matches the feature's earlier label. Cloud scheduled tasks were previously known as routines. Someone who learned `/routines` can keep typing it, but "cloud scheduled tasks" is the term to use when searching the Claude Code docs.